**I added the compaction edit to `context_management.edits` in my Claude Messages API request. Is that everything, or is there something else to send?**

There is one more piece: the beta header `compact-2026-01-12`. Threshold compaction, where the API summarizes older context automatically once input tokens reach a trigger, is a beta feature, and the Messages API requires that header for it. A complete opt-in therefore has two parts with similar names. The edit `compact_20260112`, written with an underscore and an unbroken date, goes in `context_management.edits`. The beta header `compact-2026-01-12` is written with hyphens throughout. Compaction then starts at 150,000 input tokens by default, and you can set a different trigger of at least 50,000.